**Claude made a spreadsheet and a CSV in one chat. Do I need different URLs to download them?**

If both appear in the message's `generated_files` array, one URL pattern serves both. That array lists files the assistant created through tool use, and the Compliance API's two generated-file endpoints, Download a Claude-generated file and Get generated-file metadata, accept every ID in it. This holds even when one ID starts with `claude_gen_file_` and another with `claude_file_`. The download path changes only with the array:

```
/v1/compliance/apps/chats/generated-files/{id}/content   (ID from generated_files)
/v1/compliance/apps/chats/files/{id}/content             (ID from files)
```

These endpoints are for Claude Enterprise organizations and need a Compliance Access Key with `read:compliance_user_data`.